Tech lead Aaron skims the first line of automated review comments to decide which pull requests are close to merging. One pull request still has a serious problem flagged in an earlier round, the author has pushed more changes, and Aaron wants to know whether the follow-up review could greet him with an approval phrase anyway.

Claude Code 2.1.305 changed this in Code Review. A re-review, meaning a later review of a pull request that was reviewed before, no longer opens with LGTM while earlier blocking findings are still open.

The condition is specific: it concerns re-reviews, and it holds while blocking findings from earlier remain open. On Aaron's pull request, the re-review will not begin with LGTM as long as that blocking finding stays open.